**What happens to `fine-grained-tool-streaming-2025-05-14` on Claude Sonnet 5.6**

`fine-grained-tool-streaming-2025-05-14` is a beta header that Messages API code written for Claude Sonnet 4.5, Claude Sonnet 4 or Claude Haiku 4.5 might still send. Stop sending it when that code moves to Claude Sonnet 5.6. If the request includes a computer use or browser use toolset, the header makes it fail with a 400 error. The replacement is a setting placed on each user-defined tool that needs it:

```text
eager_input_streaming: true
```